# Troubleshooting: 409 and 5xx responses when creating a plugin

These entries apply to `POST /v1/organizations/plugins` in the Plugins API, which is limited to Claude Enterprise organizations without HIPAA readiness enabled. Check the `error_code` as well as the status, since three different conflicts share `409`.

**`409 plugin_name_taken`.** The target marketplace already has a plugin of this name. Consider first whether an earlier attempt of your own could have created it, and if so, find out whether that upload was stored. The error may carry `details.plugin_id`, but someone else might have made that plugin. Add a version to it only when it is the plugin you intended to update. When it is not, or when `details.plugin_id` is missing, change `name` in the manifest and upload under the new name.

**`409 skill_name_taken`.** The plugin is headed for the library marketplace (the default destination), and one of its skills shares a name with an organization skill. Either rename the plugin's skill or remove the organization skill in claude.ai.

**`409` without an `error_code`.** There are two causes: another upload of the same name to the same marketplace is running, or the name is held by a plugin that this API does not list. Retry with backoff. If the conflict lasts more than a few minutes, change the manifest `name`.

**`503 registration_pending`.** The plugin exists, but its registration did not finish. Do not send the create again. Upload the same files as a version of `details.plugin_id`; versions are uploaded with `POST /v1/organizations/plugins/{plugin_id}/versions`.

**Any other `5xx`.** The outcome is uncertain, because the plugin might have been created. Find out whether the upload was stored.